# Design note: attributing gateway traffic with Claude API user profiles

**Context.** Our gateway resells Claude API access to developers. In Anthropic's terms these developers are our end customers: customers who use Claude through our platform. Resold API access is one of the cases that user profiles address, alongside cases such as a support chatbot that an app's users talk to.

**Decision.** We create one user profile per developer account and send that profile's ID on every request the gateway makes for that developer.

**Reasoning.** A user profile lets Anthropic tell a developer's traffic apart from our own usage and from the traffic of the other developers. If a restriction or a ban follows from one developer's usage, it can apply to that developer's profile instead of our whole organization.

**What we disclose.** Creating and using profiles doesn't require us to share identifying information about the developers. The ID that Anthropic returns for a profile is opaque. Whatever details we provide at creation, none of them are held in the ID that travels with each request.

**Rollout.**

1. Create a profile for every existing developer account, and for each new account as it is added.
2. Store the profile ID with the account, and have the gateway send it on each of that developer's requests.
3. Check that developer requests carry a user profile ID, since that check is part of the setup.